Three regional branches of a furniture retailer run the same assembly-help chatbot, each on a different cloud account. The developer wrote a check for replies that get cut off over a possible policy violation, but she only shipped it to the branch on the Claude API, unsure whether it applied elsewhere.

The check belongs in every deployment. It handles streaming refusals, where a safety classifier stops a response while it streams. In the Messages API they have the status Available for all models on seven platforms: the Claude API, Claude Platform on AWS, Amazon Bedrock, Amazon Bedrock (bedrock-runtime), Claude Models on Google Cloud (Anthropic managed), Claude Models on Google Cloud (Google managed) and Microsoft Foundry.

Each branch's handler should read the stop reason when the stream ends. If `stop_reason` is `"refusal"`, it replaces the partial text with a message and removes the declined turn from the history.